**Migrating a Claude chatbot from Ruby to PHP. Does the message thread helper translate one to one?**

The behavior does, but the method that sends a turn has a different name. Ruby uses `send_message`:

```ruby
client.beta.messages.thread(...)
thread.send_message({...})
```

PHP uses `send`:

```php
$client->beta->messages->thread(...)
$thread->send([...])
```

In each case the first call creates the helper and the second sends a turn, with `...` standing for your values. The helper requires Ruby SDK 2.2.0 or PHP SDK 1.2.0, or later. It wraps message threads, a beta Messages API feature in which later requests carry only new messages. In both languages the helper holds the full conversation in memory only, so keep your own copy if the chat must outlive the process.